**Looking without touching: how browser use observes a page**

Before acting on a webpage, an agent has to learn what is there. The Claude API's browser use tool, declared as `browser_toolset_20260801` and executed by your application, includes six observing members with very small inputs. `screenshot`, `get_page_text`, `read_console`, and `read_network` accept just an optional `tab_id`. `find` adds a `query`, and `zoom` adds a `region`.

Consider an agent checking a newly published tutorial whose embedded demo stays blank. The prose is best read with `get_page_text`, which is suited to text-heavy pages such as articles and documentation. Its plain-text result covers visible text and favors the main article content. `read_page` answers a different question by returning the accessibility tree with element references.

Evidence about the demo may lie in the tab's diagnostics. Both diagnostic members are off by default, so the toolset entry must turn them on before Claude is offered them:

```json
{
  "type": "browser_toolset_20260801",
  "configs": {
    "read_console": { "enabled": true },
    "read_network": { "enabled": true }
  }
}
```

`read_console` returns log, warning, and error lines. `read_network` returns each request's method, URL, status, MIME type, and timing. Both give one line per entry and cover only what accumulated in the tab since the last read, so an error reported once does not appear again in the next call unless the page logs it again.

A fourth option for the demo, `javascript_exec`, goes beyond observing. It executes script in the page context, and the value of the last expression comes back as text. That member is also disabled by default and should remain so unless the task needs it. The entry above leaves it at its default.